Nothing failed in the logs when a chess broadcast tool moved to Claude 4.7, but the overlays marking pieces on its 1920x1080 frames slid toward the bottom right. The conversion code still had the old model's image limits hard-coded.

Claude returns pixel coordinates for the image it processes, and that size depends on the model's tier. Standard-tier models (all except Claude 4.7 and later) allow 1568 px on the long edge and 1568 visual tokens, so the frame becomes 1456x819. Claude 4.7 and later models allow 2576 px and 4784 visual tokens. The frame costs `ceil(1920 / 28) * ceil(1080 / 28)`, or 2691 tokens, so it is not resized there.

The stale code kept multiplying x by 1920/1456. Applying the wrong tier shifts every coordinate without raising an error, so the tool should select both limits from the model used in each request.